# Troubleshooting: label parsing and consistency in a Claude Haiku 5.5 classifier

These entries apply to Python code that calls `client.messages.create` in the `anthropic` SDK with `claude-haiku-5-5` and asks for a label between `<category>` tags, as in the Claude Cookbook guide "Classification with Claude".

**The parser looks for `</category>` and never finds it.** When the request sets `stop_sequences=["</category>"]`, generation ends right after the label and the closing tag is trimmed. Expect a reply shaped like `<category>Label`, and split on the opening tag.

**The first content block is not the label.** A thinking block may come before the answer from Claude Haiku 5.5, so position in `response.content` is not a safe guide. Select blocks by type:

```python
text = "".join(b.text for b in response.content if b.type == "text")
label = text.split("<category>")[-1].strip()
```

The first line gathers only text blocks. The second takes whatever follows the opening tag and removes whitespace.

**Nothing ends the reply after the label.** Check both halves of the output control. The prompt has to request the label between category tags, and the request has to include the stop sequence, which is the string at which Claude stops writing.

**You want to set `temperature` for more consistent labels.** That option is unavailable. Current Claude models, Claude Haiku 5.5 among them, do not accept `temperature`, `top_p`, or `top_k`. Remove all three from the request and leave sampling at its defaults. Consistency comes from the constrained output format: a tagged label that is cut off by the stop sequence.